**Where the Zoom Video SDK telephone report lives**

For the telephone report, the Zoom Video SDK API provides an endpoint under `/videosdk/report/`, alongside the cloud recording, daily usage, operation logs and webhook logs endpoints. The full request is:

```
GET https://api.zoom.us/v2/videosdk/report/telephone
```

According to the Video SDK reference in the partner-built Zoom plugin (anthropics/knowledge-work-plugins), which mirrors the official Zoom API Hub OpenAPI document, the summary is "Get telephone report" and the operation ID is `vsdkReportTelephone`.